`MessageCreateParams.builder()` from `com.anthropic.models.beta.messages` offers two methods for server-side refusal fallbacks, a beta feature recommended for new Claude Fable 5.2 code in the Claude Java SDK. The first takes no arguments:

```java
.fallbacksDefault()
```

The second lets the developer name the models:

```java
.fallbacksOfFallbackParams(List.of(
    BetaFallbackParam.builder().model(Model.CLAUDE_OPUS_4_8).build()))
```

Whichever is chosen, the feature needs its beta header, `server-side-fallback-2026-07-01`, and the builder adds it with one more call:

```java
.addBeta(AnthropicBeta.SERVER_SIDE_FALLBACK_2026_07_01)
```